Which agent operation in Claude Managed Agents can't be reversed? It is the one that leaves existing sessions running while blocking every new session from referencing the agent and freezing the agent as read-only. That operation is archiving, performed with `POST /v1/agents/{id}/archive`. Since the API offers neither an unarchive nor a `delete` for agents, nothing comes after this state. Treating it as housekeeping is a mistake for any agent in production, which would stop accepting new sessions for good.